**Q: When we remove a post, the author emails asking for the reason, and our current classifier gives us nothing to say. Would moderating with Claude help?**

It would. Claude can generate detailed and coherent justifications for its content moderation decisions, so you have a clear explanation to pass along to the person whose post was flagged. The same kind of explanation can be given to regulators.

This quality is called interpretable reasoning: the reasoning behind a decision is stated in a form that people can read and follow. Needing it is one of the key indicators for choosing Claude over a traditional machine learning or rules-based approach. The transparency helps build trust with users and supports accountability in your moderation practices.